An IT administrator named Tomás looks after several organizations that belong to one parent company. He is building an overview of activity and would like to see the local sessions from those organizations together, starting from a list, since he has no particular session in mind.

The Claude Compliance API has an endpoint for this, among its Sessions endpoints:

```
GET /v1/compliance/apps/sessions/local
```

The request lists local sessions across the organizations that the API key may read. What Tomás sees therefore depends on his key: the list spans the organizations it is permitted to read, and the path itself names no organization. This endpoint is the list for local sessions specifically. Remote sessions, meaning Cowork sessions in Anthropic-managed cloud environments, have their own list at `GET /v1/compliance/apps/sessions/remote`.